**Response fields of Get project document content**

`GET /v1/compliance/apps/projects/documents/{document_id}`, the Claude API's Compliance API endpoint for one project document, responds with an object that has five top-level fields: `id`, `content`, `created_at`, `filename` and `user`. The first four are strings, and `user` is an object or null. A 200 response looks like this:

```json
{
  "id": "claude_proj_doc_01Qr8StUvWxYzAbCdEfGhJjK",
  "content": "# Design notes\n\n- Item one\n- Item two\n",
  "created_at": "2025-03-12T18:22:41.123456Z",
  "filename": "design-notes.txt",
  "user": {
    "id": "user_01WxYzAbCdEfGhJkMnPqRsTu",
    "email_address": "jane.doe@example.com"
  }
}
```